Three nested attributes, `always_allow`, `always_ask` and `auto`, make up the default tool-execution permission policy for an MCP server's tools in the `anthropic_beta_agents` data source. All three are read-only, and none of them has any inner fields listed in the schema. In the public-beta Anthropic Terraform provider (`anthropics/anthropic`), the object that contains them is `items.tools.mcp_toolset.default_config.permission_policy`, which gives these paths:

```
items.tools.mcp_toolset.default_config.permission_policy.always_allow
items.tools.mcp_toolset.default_config.permission_policy.always_ask
items.tools.mcp_toolset.default_config.permission_policy.auto
```